After a fault in the back-office step that finalizes trades also stops clients from placing new orders, the head of trading operations asks why one failure spread so far. She wants to know what splitting the system would change.

Anthropic's Code Modernization Playbook includes a sample scenario in which an unnamed financial services firm used Claude Code to decompose a monolithic trading system into microservices, meaning services that are developed, deployed and scaled independently. The scenario says the decomposition enabled three things:

- independent deployment of services
- automatic scaling based on load patterns
- fault isolation, where settlement failures don't impact order placement

Fault isolation speaks to her incident directly. In the scenario, order management and settlement processing were identified as separate service boundaries, and a settlement failure no longer affected order placement.